Cloud sessions in Claude Code enable asynchronous development workflows. A cloud session runs on cloud infrastructure with code from a GitHub repository, so the user's part comes at the start and the end: assign a larger task, let Claude work on it independently, and come back later to review the completed work.